**Briefing: Code Lookup in the ICD-10-CM Coding Skill**

**Subject.** The ICD-10-CM Coding Skill, which derives claim diagnosis codes from clinical notes, is one skill in the experimental Claude for Healthcare plugin from the anthropics/healthcare GitHub repository. It is meant for payers and providers.

**The rule.** No code is supplied from memory. Each one is confirmed against a current ICD-10-CM source, a step the skill calls verified lookup. The purpose is correct handling of post-2022 changes to the code set, such as F32.A.

**The mechanism.** Lookups have a single route, the ICD-10 Codes connector bundled with the plugin. The connector offers three tools:

- `search_codes`
- `lookup_code`
- `validate_code`

Neither shell access nor network access is requested by the skill itself.

**The failure case.** Without the connector, the skill does not fall back on recall. It stops and asks for the connector. Its README explains this choice by naming unverified recall as the main source of errors that come from a stale code set.

**Getting it.** Running `/plugin marketplace add anthropics/healthcare` and then `/plugin install healthcare@healthcare` installs the plugin, and the skill comes with it.

**What may follow.** The README says that more code-system skills, for procedure coding and for drug/supply coding, and a coding-audit workflow will take their place beside this skill in the plugin as they are built.

**Limit.** Verified codes still need certified coder review, and the billing provider remains responsible for the final claim.